**Q: Which metric shows how long sessions have been sitting idle on a Claude Code self-hosted runner?**

Read `claude_code_self_hosted_runner_session_idle_seconds` from the Prometheus metrics that each runner serves. Every session the runner holds gets its own series. The value is `0` while the session is busy, and otherwise it's the number of seconds since the session went idle.

Two other readings tell you something as well. If a runner exposes no series for this metric, no session is holding it. If the runner's metrics don't answer at all, its process may have exited. This applies to Claude Code self-hosted environments, which run cloud sessions on your own runners and are in public beta on Team and Enterprise plans.